Web search in the Message Batches API works under two rules, one about price and one about speed. A search call made from a batch is priced the same as a call to Claude's web search tool in a regular Messages API request. To protect shared capacity, the Batches API throttles web search requests for each organization. As a result, a large batch containing many searches might take longer to complete.